`computer_20250124` is the older of the two earlier beta versions of Claude's computer use tool, and it requires the `computer-use-2025-01-24` header. It is used with Claude Sonnet 4.5, Claude Haiku 4.5, Claude Opus 4.1, Claude Sonnet 4 and Claude Opus 4. Four of those, all except Claude Haiku 4.5, are retired on Anthropic-operated platforms. Claude Opus 4.5, which uses `computer_20251124` instead, is deprecated on those platforms. Partner-operated platforms decide their own retirement schedules.